**List organizations and `evaluated_at` in a comparison run**

List organizations supplies the `uuid` of every linked organization for the daily Compliance API job that compares stored attestation activities with Security posture results. The job calls the Security posture endpoint one time per `uuid`. For each organization, it saves the `evaluated_at` value from the first 200 response it ever receives; that value marks the organization's first run. None of this begins until the day's daily re-read of the Activity Feed has completed, which ensures late activities are already stored.